Different prompts about the same PDF can share a single download and a single encoding step. The Python loop below builds one entry per prompt for Claude's Message Batches API, and every entry points at the string created once at the top, `pdf_data`. The variable `pdf_url` is the document's address.

```python
import base64
import httpx2

pdf_data = base64.standard_b64encode(
    httpx2.get(pdf_url, follow_redirects=True).content
).decode("utf-8")

prompts = {
    "findings": "What are the key findings in this document?",
    "insights": "Extract 5 key insights from this document.",
}

requests = [
    {
        "custom_id": label,
        "params": {
            "model": "claude-opus-5-6",
            "max_tokens": 1024,
            "messages": [
                {
                    "role": "user",
                    "content": [
                        {
                            "type": "document",
                            "source": {
                                "type": "base64",
                                "media_type": "application/pdf",
                                "data": pdf_data,
                            },
                        },
                        {"type": "text", "text": prompt},
                    ],
                }
            ],
        },
    }
    for label, prompt in prompts.items()
]
```